**I have about twenty prompt hooks on a single event in Claude Code. Do they all fire at once, or do some get dropped?**

Neither. Claude Code 2.1.302 (October 16, 2026) changed prompt hooks and agent hooks so that at most 12 of one event run at a time. Hooks beyond that number wait their turn.

With twenty prompt hooks on one event, up to 12 run together and the other eight wait. The cap of 12 is about how many run concurrently for one event, and the two hook kinds it was announced for are prompt hooks and agent hooks.